Filling in a project proposal, an engineer at a ski resort needs three answers before building a lift-status agent that calls the resort's own systems from its own machines: where the capability is offered, how mature it is, and what identifies it on requests.

The capability is custom tools in self-hosted sandboxes, part of Claude Managed Agents. A custom tool is run by your own code, and a worker inside your sandbox can serve it.

- Platforms: the Claude API and Claude Platform on AWS.
- Status: beta on both.
- Beta header: `managed-agents-2026-04-01`.

Supported models include `claude-opus-5-6`, `claude-sonnet-5-6` and `claude-haiku-5-5`. The proposal should record the beta status whichever of the two platforms the resort picks. To use a prebuilt worker for these tools, the team needs the SDK worker from the Python, TypeScript or Go SDK.